**Where the prefix check runs**

The prefix check, which confirms that content ahead of a resent thinking block is unchanged, runs on the Claude API and on some cloud platforms. It looks at a block only if a model with preserved thinking, such as Claude Sonnet 5.6, produced it and the request goes to one of those models. Other models sit outside it on the Claude API. Claude Opus 5, for example, doesn't run the check, and its thinking blocks aren't covered by it.